**Q: In my iOS app with an embedded Zoom meeting, I'd like a popup telling people which AI features are active, but not an empty one when none are. Is there a pattern for that?**

There is one in the Zoom plugin's meeting-sdk reference (anthropics/knowledge-work-plugins), written in Swift for the Zoom Meeting SDK:

```swift
func showAICompanionInfo() {
    guard let aiController = getAIController() else { return }
    
    var features: [String] = []
    
    if aiController.isFeatureAvailable(.smartSummary) {
        features.append("Meeting Summary")
    }
    if aiController.isFeatureAvailable(.smartRecording) {
        features.append("Smart Recording")
    }
    
    if !features.isEmpty {
        let message = "AI Companion features active: \(features.joined(separator: ", "))"
        showAlert(title: "AI Companion", message: message)
    }
}
```

It asks the AI Companion controller about two features and collects a label for each available one: "Meeting Summary" for `.smartSummary` and "Smart Recording" for `.smartRecording`. The `!features.isEmpty` check means the "AI Companion" alert, with its comma-separated list, appears only when at least one label was added.